The Claude Academy lesson "AI's impact and your discipline" acknowledges that the disruption caused by AI is not uniform. It offers two illustrations: a curriculum may stay stable while assessments transform, or pedagogy may evolve while core content remains constant. The lesson, which belongs to the course on teaching AI Fluency, summarizes the point in a takeaway: impact and disruption patterns vary, with some areas transforming and others remaining stable.